**Editor's corrections to a draft wiki article on risk detection**

A teammate drafted an internal article about risk detection, the self-hosted Claude Managed Agents feature that runs checks on agents' sessions. Four sentences came back with corrections.

*Draft: "Turning on risk detection also makes it pause agents automatically."*
Correction: Automatic pausing has its own switch. On the **Risk detection** page, click **More actions**, turn on **Auto-pause**, and confirm.

*Draft: "A pause only holds back new sessions, and Resume restores everything."*
Correction: Blocking new sessions is one of three effects. The pause also stops every running session of the agent and ends the sandboxes of all its sessions. An administrator can click **Resume** on the agent's page, but the sandboxes stay gone, and the agent may be paused again by the next check.

*Draft: "To retire the feature, disable it on the server and then clean up paused agents."*
Correction: Reverse the order. Resume the paused agents that should run again first, because the console loses the ability to resume them once the feature is off on the server. Only then set `serve: false` under `risk_detection` in the settings file and apply the change. If the goal is just to stop the checks, **Turn off risk detection** in the console does that.

*Draft: "The settings file always has the final say."*
Correction: On Docker Compose it can be overridden. If `.env` contains a `CMA_RISK_DETECTION__SERVE` line, that line takes priority over the file. When turning the feature off, delete the line and follow the Docker Compose restart step.